A priced proposal can start from rough material: written notes, photos, or a request for proposal (RFP). Claude converts any of these into the proposal and waits for the user's approval before it goes out for signature. The skill that handles this is proposal-builder, part of the Small Business plugin that Pro, Max, Ultra, Team and Enterprise users can add in Claude on the web or the desktop app.